**`REFRESH_MARGIN_SECONDS` and `on_hold` in the refresh sample**

Anthropic's full refresh sample for Linked billing (Claude Platform OAuth, beta) sets its margin like this in Python:

```python
REFRESH_MARGIN_SECONDS = 600
```

It refreshes a customer's tokens when the access token has less than 10 minutes left, so call it for each customer more often than every 10 minutes. A per-customer lock is held from reading the stored tokens until the new ones are stored. Before the refresh token leaves the process, the sample marks the stored tokens `on_hold`, so that a crash can't lead to a second send.